Separate RNA and protein objects from a CITE-seq experiment have to become one AnnData object for totalVI, with the protein data held in `obsm`. A copy of the RNA object serves as the base.

```python
adata = adata_rna.copy()

adata.obsm["protein_expression"] = adata_protein.X.toarray() if hasattr(adata_protein.X, 'toarray') else adata_protein.X

adata.uns["protein_names"] = list(adata_protein.var_names)
```

The `.toarray()` call runs only when the matrix has that method. In `citeseq_totalvi.md`, from the scvi-tools skill of Anthropic's Bio-Research plugin, the names go to the `uns` key `"protein_names"` and the matrix goes to the `obsm` key `"protein_expression"`.